The task-management skill in Anthropic's productivity plugin covers extracting tasks from meetings and conversations. When Claude summarizes one, the skill tells it to offer to add three kinds of items to the task list: commitments the user made (for example, "I'll send that over"), action items assigned to the user, and follow-ups that were mentioned. The skill attaches a condition: "Ask before adding - don't auto-add without confirmation."